**Changing the Snowflake host after the Claude Tag connector is saved**

An admin who needs a different Snowflake host on an existing Claude Tag connector should look for **Allowed hosts**, the label that the connect form's **Allowed websites** setting carries during editing. The path is **Organization settings > Claude Tag > Claude's connectors**, then **Snowflake**, then the menu on the credential's row in the **Access from** table, then **Edit**. That opens the **Edit connection** dialog, where **Save** confirms the new host.